Log review is the final step of breach response for MCP tunnels on Claude Platform (research preview). It covers three sets of logs: those of the proxy, of cloudflared and of the MCP servers. The period to inspect is the window of suspected compromise, and the inspection should be finished before the newly provisioned tunnel is brought online.